Researchers at a market-analysis agency want their agent to answer follow-up messages while a long tool call is still running. Lena, who maintains the agent, looks for the switch.

The setting is `async_tools` on the Update Deployment endpoint of Claude Managed Agents (`POST /v1/deployments/{deployment_id}`, beta header `managed-agents-2026-04-01`). It determines whether the agent in future sessions can keep working and respond to messages during its tool calls. The deployment, which is the configured agent instance, reports the current state in its object, for example `"async_tools": {"type": "disabled"}`.

Lena should expect three things. The change applies from the next run. With `enabled`, the request fails with a 400 error if any model that the agent can use lacks support for async tools. And the field cannot be null: to leave it unchanged, she omits it.